`fixes_only` is a setting in the probe file `.git/claude-security-probe.json`, read by the ci-review skill of the Claude Security plugin for Claude Code. When it is `true`, the skill treats the scan as already done and takes as its report directory the one in `reports` that holds `CLAUDE-SECURITY-COMPLETE`. It does the suggest-patches step (step 3) on that report and then the final report (step 7). The scan, the re-check of previous findings, the completion mark and the explanations (steps 2, 4, 5 and 6) are skipped.